A sensitivity grid in a discounted cash flow (DCF) model shows how the implied share price changes as two assumptions move, such as WACC (weighted average cost of capital) and terminal growth. Each cell should contain a formula that reruns the whole DCF with that row's and column's values, and no cell should be estimated, left blank or replaced by a note to the user. That instruction to Claude comes from the dcf-model skill in Anthropic's anthropics/financial-services repository on GitHub.